To have Claude Code switch between light and dark along with your operating system's appearance, let it detect the terminal background instead of picking a fixed theme. The link to the OS runs through the terminal: when the terminal changes with the OS appearance, the Claude Code theme changes too. This behavior comes from the auto option, which you select by running `/theme` in Claude Code.